After finishing a Claude plugin for recipe costing, Lucía has been telling restaurant owners about it one at a time. She wants strangers to come across it on their own while they use Claude.

The place for that is Anthropic's directory at claude.ai/directory. It is the catalog inside Claude where people find and add plugins, which are packages that bring a product or workflow into Claude, and connectors, which let Claude reach a product or data.

Once her plugin is ready, Lucía submits it to the directory. Anthropic checks each submission before listing it. A listing lets people on the Free, Pro, Max, Ultra, Team, and Enterprise plans add the plugin on claude.ai, so a solo chef on Free and a restaurant group on Enterprise can both pick it up.